**Q: What do I end up with on paper after working through Skill 7, problem inversion, in the Bio-Research plugin?**

The output is a three-page Problem Inversion Analysis. Page 1 describes the current situation: the obstacle, the root cause of being stuck, the original plan and your current capability. Page 2 applies the three strategies of the Problem Inversion Strategies reference, which are unfixing parameters, comparable goals and moving from answer to question. Page 3 gives the recommended path, covering the selected strategy, the new direction, why it is better, a communication approach for framing the pivot, and a timeline. When explaining why the path is better, the argument should be not just "it works" but "it's more interesting."